An IT director at a mid-sized logistics firm has been asked by her executives what changed recently in the Claude tools her company uses, and whether different departments can now get setups suited to their own work.

Her answer comes from Anthropic's announcement of February 24, 2026, which updated Cowork and its plugins for enterprises. Plugins, in Anthropic's description, turn Claude into specialized agents for a role or department. The release had five parts. Companies could now build private plugin marketplaces to distribute plugins across their organization. Plugins became easier to build and customize. Admins got more control over marketplaces and connectors, which link Claude to tools a company already uses. New plugins and connectors arrived for a wider range of job functions. Finally, Claude could work across Excel and PowerPoint, end-to-end and passing context between the apps, in an early research preview.